**Telling new projects from old ones**

Lucía runs internal training at a retail chain and wants to know which Claude chat projects were started after her spring workshop. So far she has guessed from project names.

Her organization is on Claude Enterprise, so she can ask a developer to call the Get Chat Project Usage endpoint of the Claude API with a key that has the `read:analytics` scope. Each row in the response includes `created_at`, the time the project was created, written as an RFC 3339 timestamp:

```json
"created_at": "2019-12-27T18:11:19.117Z"
```

The developer compares that value with the workshop date. One exception needs handling: `created_at` is null if the project was deleted before attribution was recorded. The script therefore checks for null before parsing the timestamp and lists those rows apart from the dated ones.